To give agents specialized knowledge, workflows and tool integrations, Anthropic suggests exploring Agent Skills. For models, tools and technical documentation, it sends builders to the Claude Developer Platform, where API documentation, implementation guides and prompt engineering techniques are available. Both recommendations appear among the next steps listed at the end of Anthropic's guide "Building effective AI agents."